Where does an administrator look to learn that someone removed a group's or the organization's installation setting from an organization-owned plugin? Comparing yesterday's plugin object with today's by modification time shows nothing, because a removal through the Claude Enterprise Plugins API leaves the plugin's `updated_at` as it was. A cache keyed on that timestamp would keep serving the old view of who can use the plugin. The place that records the change is the Activity Feed of the Compliance API.